`claude --agent evaluator -p` is how a wrapper script calls the evaluator subagent in anthropics/cwc-long-running-agents. The evaluator is a separate reviewing agent that returns `PASS` or `NEEDS_WORK` with findings, and the call takes a review prompt:

```bash
claude --agent evaluator -p "<review prompt>"
```

What the loop does with the verdict is up to the user. When the answer is `NEEDS_WORK`, the findings become the starting prompt for the next builder session, and that step closes the build/evaluate/rebuild loop.